The `tres-rollup-review` skill, part of the TRES Finance plugin for Claude Code, lists verified filter names for `subTransaction` in TRES Finance's GraphQL API. The wallet filter is `belongsTo_In`, the asset key filter is `asset_In`, and direction is `balanceFactor` (-1 / 1). Amounts use `amount_Gte` and `amount_Lte`. Counterparties use `sender_Identifier_In` and `recipient_Identifier_In`. Method ids use `tx_MethodId` (single) or `tx_Classification_MethodId_In`, and sub-transaction type uses `type` or `type_In`. The list also has `excludeRollups: true`, `excludeGasFees: true`, and the DateTime filters `timestamp_Gte` and `timestamp_Lte`.